**Q: For a plugin hook that needs judgment, like whether a file write follows our conventions, a prompt-based hook is the recommended type, yes? Does it work on any event?**

Yes to the first question. The component schemas of the create-cowork-plugin skill (anthropics/knowledge-work-plugins) recommend prompt-based hooks for complex logic. Such a hook has `"type": "prompt"`, the prompt text, and a timeout, and the sample prompt includes `$TOOL_INPUT`:

```json
{
  "type": "prompt",
  "prompt": "Evaluate whether this file write follows project conventions: $TOOL_INPUT",
  "timeout": 30
}
```

It does not cover every event. Of the nine hook events available in `hooks/hooks.json`, four are listed as supported for prompt-based hooks: Stop, SubagentStop, UserPromptSubmit and PreToolUse.